**Q: The `region` for `zoom` in the Claude Messages API's computer toolset is measured in the display's physical pixels, correct?**

No. The coordinates are in the full-screenshot space, not physical display pixels. The `zoom` action captures a rectangular part of the screen, and its input, `ComputerZoomInput`, describes that rectangle with a `region` array of numbers in the order (x0, y0, x1, y1). The array has `minItems: 4` and `maxItems: 4`, so it holds exactly four values. An input with illustrative coordinates looks like this:

```json
{ "region": [100, 200, 500, 400] }
```

All four of those numbers refer to positions in the full screenshot.